**Dropped or read and billed: two outcomes for a mismatched thinking block**

When a Claude API request succeeds even though the content before a thinking block differs from what that block recorded, the block was either dropped or let through. Letting it through happens on only some models with preserved thinking, and only if `thinking.block_binding.prefix_mismatch_behavior` is unset; Claude then reads the block as is, and you pay for it. With the beta header `thinking-binding-controls-2026-08-01`, `input_transformations` labels a drop `thinking_dropped` and a pass-through `thinking_mismatch_allowed`. Fixing the cause is your job in both cases, and both carry the reason `prefix_binding_mismatch`.